**Q: My understanding is that a TRES Finance rollup rule needs wallet, asset, platform, direction and a fees setting, and that everything else in the rule is optional. Correct?**

Yes. According to the tres-rollup-rules skill in the TRES Finance plugin for Claude Code, the RollupRule object, which defines the sub-transactions to aggregate, has five required fields. `internalAccountId` is an integer identifying the wallet, `assetId` is the asset key, and `platform` is an enum. `balanceFactor` gives the direction as INFLOW or OUTFLOW, and `fees` is INCLUDE, EXCLUDE or ONLY. A rule using only those five looks like this:

```json
{
  "internalAccountId": 123,
  "assetId": "ethereum_native",
  "platform": "ETHEREUM",
  "balanceFactor": "OUTFLOW",
  "fees": "ONLY"
}
```

This one selects only the fee sub-transactions on outgoing native Ethereum activity for wallet 123.